**Q: Biostatistician here. Which headings will I see for the statistics in a protocol drafted with the clinical-trial-protocol skill from Anthropic's anthropics/healthcare repository?**

Section 9, Statistical Considerations, has four subsections in the skill's table of contents: 9.1 Statistical Hypotheses, 9.2 Sample Size Determination, 9.3 Populations for Analyses and 9.4 Statistical Analyses.

Subsection 9.4 is divided into nine parts, numbered 9.4.1 to 9.4.9. In order, they are the general approach, analysis of the primary efficacy endpoint(s), analysis of the secondary endpoint(s), safety analyses, baseline descriptive statistics, planned interim analyses, sub-group analyses, tabulation of individual participant data, and exploratory analyses. The skill's README warns that generated protocols do not substitute for professional biostatistician review.